**Q: Our people-ops manager has a custom role that manages members in Claude Enterprise. An Owner is leaving the company. Can she remove him, and promote someone else to Admin?**

Not with ordinary admin permissions. On Claude Enterprise plans, the admin permissions on a custom role can't grant or revoke the built-in Owner, Admin, or Primary Owner roles. On the Members page, only Owners, Primary Owners, and members with Owner access can change another Owner's role or remove them.

The exception is Owner access (beta), the permission that gives a custom role all of an Owner's admin permissions. It can grant or revoke the Owner and Admin roles, so with it she could do both tasks. That exception doesn't extend to the Primary Owner role.